A freelance data engineer maintains a small open-source library on GitHub. She wants people to find it when they search, and she would like an add-on for Claude that deals with that job. Before installing anything, she wants to know who made it and whether Anthropic has marked it in any way.

GitHub SEO Skill by Devkind matches her goal. It is a plugin listed in the Claude marketplace, and its listing describes it as an Agent Skill for GitHub SEO. SEO stands for search engine optimization, the work of making something easier to find through search.

The listing answers her two questions about origin. The maker is Devkind, and the plugin carries the label "Anthropic verified". She can check both details on its marketplace page at https://claude.com/marketplace/plugins/github-seo-skill-by-devkind.